**Q: I'm new to agent security. What is prompt injection, and haven't newer models solved it?**

They have not solved it, according to Anthropic Deputy CISO Jason Clinton. His CISO's guide to agentic AI describes prompt injection as an attacker hiding instructions inside content that an agent reads, so that the agent follows the attacker instead of the user. Any agent that touches untrusted content could be exposed, depending on how robust the model's defenses are. Clinton does report progress: as models grow more capable, he says, they are getting meaningfully better at resisting injection, and attack success rates keep falling. He is explicit, though, that those rates are "not zero."